Cron schedules on Claude Managed Agents scheduled deployments (beta) are matched against the literal wall clock of the configured timezone. `"0 20 * * *"` in `America/New_York` therefore fires at 8:00 PM local time under EST and under EDT alike. Daylight saving transitions bring two edge cases. A time that does not exist on a spring-forward day, such as 2 AM, is skipped. A time that happens twice on a fall-back day fires twice. Where a missed or duplicate run is unacceptable, pick a time outside the 1-3 AM local window or schedule in UTC.